**What's the naming convention for a repo that holds an experimental MCP extension, and do we need an accepted SEP first?**

You don't need an accepted SEP. SEP-2133, the Final-status Model Context Protocol proposal created 2025-01-21, lets any maintainer create an experimental extension repository while the related SEP is still a draft, or before any SEP has been submitted (this is a MAY).

The repository lives in the official `modelcontextprotocol` GitHub organization, and its name starts with `experimental-ext-`. An example is `https://github.com/modelcontextprotocol/experimental-ext-interceptors`. Repositories for official extensions use the shorter `ext-` prefix instead. SEP-2133 is kept as a historical record of the accepted design, and the current MCP specification is authoritative for later changes.